**Q: In Anthropic's Prior Authorization Review skill, does Claude look up the provider, the diagnosis codes and the coverage policy one after another?**

No. The Intake & Assessment subskill (Subskill 1) of the Prior Authorization Review skill, in Anthropic's anthropics/healthcare GitHub repository, tells Claude to run those three lookups concurrently in Step 2. Each goes through its own MCP connector: the NPI connector verifies provider credentials, the ICD-10 connector validates diagnosis codes, and the CMS Coverage connector searches for applicable coverage policies (LCDs and NCDs). The stated reason is speed: "Parallel MCP calls save time." The subskill's checklist of things to do makes the same point, telling Claude to execute MCP calls in parallel where possible during Step 2.